A bike-share operator's repair-dispatch agent stalls halfway through some jobs. The Python client was first written for the Claude API, and it contains no code for approving a tool call. It now talks to Claude Managed Agents on Amazon Bedrock, which is in beta.

The cause is the permission policy, the setting on a toolset that decides whether a call runs, waits for approval, or is denied. Amazon Bedrock gives toolsets other default policies than the Claude API does. On the Claude API, calls from the agent toolset (the built-in tools) don't wait by default, so a client written for it might have no confirmation handling. On Amazon Bedrock both outcomes occur: a call can run with no approval, and another can wait. The developer adds code that responds to the confirmation request of a waiting call or interrupts the session.